# Decision guide: reply, fork, or fan out in Claude Tag

Three moves in Claude Tag for Slack look alike, since all of them involve threads, but each fits a different need.

| Your situation | What to do |
| :- | :- |
| A task is running and you want it to change direction | Reply in the same thread |
| One existing discussion should continue in a new thread | Use `!fork` |
| Several independent tasks are waiting | Ask Claude to open one thread per task |

**Reply in place to steer.** Once Claude is at work in a thread, a plain reply reaches it, and you can skip the @-mention. A redirect given there lets the session hold on to everything it has learned so far:

```text
Change of plan: target the staging config instead, and post the diff here before applying anything.
```

The request for the diff gives you and the rest of the channel a chance to review the change before Claude applies it.

**Fork for a single discussion.** The `!fork` command is the choice when one conversation already exists and its continuation belongs in a new thread.

**Fan out for a list.** From a channel thread, give Claude the independent tasks and ask for a thread for each. Claude creates a top-level message per task in that same channel and works in the replies below each one. Back in the thread where you asked, it replies with links to all of the new threads.